# Design note: making sales preparation in Claude repeatable with a Skill

**Problem.** Reps prepare for calls by searching the CRM (customer relationship management system) by hand to recall similar deals. Claude, once connected to the CRM, can pull comparable opportunities and analyze them in seconds, but a rep who does this often ends up explaining the same process each time.

**The workflow to preserve.** Given a description of the current deal, Claude searches the CRM for comparable opportunities, identifies patterns in wins versus losses, and produces a deal preparation artifact. That artifact is a brief of key insights and data points, meant to be scanned before a call.

**Decision.** Package the workflow as a Skill, which captures a preferred process for reuse. The rep instructs Claude to create a skill and describes how data should be pulled, analyzed and formatted:

```text
Create a skill based on my sales prep process: pull comparable deals
from my CRM, compare wins with losses, and format the results as an
artifact I can scan before a call.
```

**Result.** Each later request for a sales prep artifact makes Claude automatically carry out the research and analysis using new data.

**Follow-up for contested deals.** If the buyer is weighing a competitor, the rep can continue the conversation and ask Claude to search the web for that company's current positioning and messaging. Claude can then write a comparison document showing where the seller wins on this buyer's priorities, how to differentiate without attacking, and what to say when asked "how are you different from them?"